**Q: My background session ran `gh pr merge`, yet its row in agent view never got a PR label. Another session only left a comment and was linked. Why the difference?**

The link comes from what the command prints. When Claude edits, comments on, closes, or marks ready an existing pull request with `gh`, Claude Code links the session to the pull request named in that command's own output. The link appears as a label such as `#1234` at the right edge of the row in agent view (`claude agents`, research preview).

A `gh` command whose captured output names no pull request creates no link. `gh pr merge` is the common case, because it prints its result only to an interactive terminal. Your commenting session was linked because its output named the pull request.